**Q: I tried `ip_allowlist.list()` in the Anthropic Python SDK to see our organization's allowlist, and there's no such method. What am I supposed to call?**

The IP allowlist resource has two methods, and `list` isn't one of them. Reading is done with `client.beta.organization.ip_allowlist.retrieve()`, which accepts no arguments and issues GET /v1/organizations/ip_allowlist. Changes go through `client.beta.organization.ip_allowlist.update(**params)`, a POST to the identical path, /v1/organizations/ip_allowlist.

```python
allowlist = client.beta.organization.ip_allowlist.retrieve()
```

Each method gives back a `BetaIPAllowlist` object, not a paginated cursor. Keep the `client.beta.organization` prefix in your call, because the resource belongs to the SDK's beta namespace.